Granular scopes exist in Zoom OAuth because Classic scopes are broad, as the partner-built Zoom plugin's OAuth skill explains. The Classic `meeting:write:admin` grants all meeting write permissions account-wide, including create, update, delete and settings. Granular scopes split that up: `meeting:write:meeting:admin` only creates or updates meetings, `meeting:delete:meeting:admin` only deletes them, and `meeting:write:settings:admin` only updates settings. The skill applies the principle of least privilege here: "Request only the granular scopes you need."